Outgoing mail from an AI assistant's own inbox goes through `inkbox_email_send`, `inkbox_email_reply`, `inkbox_email_reply_all` and `inkbox_email_forward`. Individual messages are handled by `inkbox_email_get`, `inkbox_email_delete` and `inkbox_email_flags_update`, threads by `inkbox_email_thread_get` and `inkbox_email_thread_delete`, and attachments by `inkbox_email_attachment_get` and `inkbox_email_attachment_upload`. These eleven email tools are listed for Inkbox, a connector in the Claude marketplace whose assistant acts only when the user asks.